**I looked for a dream method under sessions and memory stores in the Python SDK and came up empty. Where is it?**

Dreams have their own place under the beta namespace: `client.beta.dreams.create`. A dream is the Claude Managed Agents job, in research preview on the Claude API, that reorganizes a memory store using past session transcripts. With `store_id` holding an existing store's ID and `session_a` and `session_b` holding session IDs, the call is:

```python
dream = client.beta.dreams.create(
    inputs=[
        {"type": "memory_store", "memory_store_id": store_id},
        {"type": "sessions", "session_ids": [session_a, session_b]},
    ],
    model="claude-opus-5-6",
    instructions="Focus on coding-style preferences; ignore one-off debugging notes.",
)
print(dream.id)  # drm_01...
```

Here `model` picks the model that runs the pipeline, and `instructions` is optional. The returned `dream.id` has the form `drm_01...`.